In Java, neither credential setter is used when a gateway token and a Claude API key must travel together. Version 3 of the Anthropic Java SDK, which uses API version `2026-10-21`, allows at most one credential per builder, so both values are set by hand: the token goes in `Authorization` with a `Bearer ` prefix, and the key goes in `X-Api-Key`. The gateway has to delete `Authorization` before forwarding. The builder method for this is `putHeader`:

```java
AnthropicOkHttpClient.builder()
    .putHeader("Authorization", "Bearer " + gatewayToken)
    .putHeader("X-Api-Key", apiKey)
    .build();
```